**One verifier for old and new agent tokens**

Until you rule out rolling back an upgrade of self-hosted Claude Managed Agents from 0.17.0 or earlier, your verifying service may see agent tokens from either release. The new release includes an extra time claim dated 15 seconds earlier than `iat`, and the old one leaves it out. Treat that claim, `nbf`, as optional during this period. If the service enforces a maximum token lifetime, start the count at `iat`.